**What is the Ashby plugin in the Claude marketplace for?**

It connects Ashby to Claude so that you can work with your ATS data, meaning the recruiting records held in an applicant tracking system, from inside a Claude conversation. The listing sits at claude.com/marketplace/plugins/ashby and carries the tagline "Search, analyze, and act on your recruiting data". Those three verbs match what the listing describes: looking up records, asking questions about hiring data and digging into it, and taking actions on it without leaving the chat. The page has an "Add to Claude" button for setting up the connection.